At `budget_reached`, a Claude Managed Agents (beta) session has paused at its session budget and accepts only settle events. Three client events that work at other times behave differently there. A steering `user.message`, which normally nudges an outcome (a goal graded against a rubric), is rejected with a 400. A chained `user.define_outcome`, meant to start the next goal, also gets a 400. A `user.interrupt` produces no error, but the session ignores it, and the current outcome remains active.